The Slop Test, used by the outreach-composer skill in Anthropic's small-business plugin to review drafts, has a check that asks "Could this go to a different company with two words changed?" If the answer is yes, the file says the message is a template with a merge field, not personalization. It adds that the prospect "has received forty of these this month."